Deployment decisions for Claude Sonnet 5, the Sonnet model released on June 30, 2026 and now listed as legacy, are written down in the same place as the model's safety evaluations. A developer researching either subject needs only one Anthropic document to cover both. That document is the Claude Sonnet 5 system card, published at https://www.anthropic.com/claude-sonnet-5-system-card.